**Q: One customer on our non-promptable Claude Platform offering wants to store its own safety data and review its own Safety Cases. I assume it just stays under our shared profile like the rest?**

It can't stay there. In a non-promptable offering with Enterprise Frontier Safeguards (EFS) on Claude Platform, an end customer that stores its own safety data and reviews its own Safety Cases is subject to two requirements that the offering's other customers are not.

First, it must be an eligible end customer. Second, the shared user profile marked as non-promptable doesn't cover it, so you create a separate user profile for that customer alone. If three customers make the same choice, that means three separate profiles alongside the shared one. Keep in mind that an end customer's user profile shouldn't change, and never more than once in any 30-day period.